**I'd like to message past customers through MyChatBot, but I'm nervous about Claude blasting everyone by accident. What stops that?**

A preview and an approval step. According to MyChatBot's Claude marketplace listing, Claude previews exactly who the outreach will reach and waits for your approval before anything sends. The MyChatBot connector supports outreach at two scales. You can send one customer a message on their channel, or you can launch an outreach campaign to a whole audience. Among the connector's tools are `immediate_outreach_preview_audience`, `immediate_outreach_create` and `immediate_outreach_update_status`.